**My colleague says LLM summaries are free-form by nature, so we could never line up fifty agreements side by side. Is that true of Claude?**

Your colleague is mistaken. Claude can generate structured summaries that follow a predetermined format, meaning a layout you settle on in advance. When fifty agreements are summarized in the same format, comparing them becomes much easier. Standardized summaries also improve readability and let legal professionals quickly grasp the key points of each document. The gain in comprehension is especially noticeable when the originals contain complex legal language or technical jargon. Wanting clear, concise and standardized summaries is itself one of the indicators that Claude suits a legal summarization project.